**`[UNCERTAIN]` and `[VERIFY]` in Claude for Law School Clinics**

`[UNCERTAIN: specific reason]` and `[VERIFY: claim — check source]` are two inline markers in Anthropic's Claude for Law School Clinics plugin. The first marks a call on which the skill is genuinely unsure: a minority rule, a debatable issue, or a jurisdiction it doesn't know well. It appears in memo, intake, status and draft. The second marks a claim stated as likely but unverified, such as a citation, local rule format or rule statement. The student must confirm it before relying on it. It is used heavily in research-start, draft, status and memo.